# How to manage long Claude Code terminal sessions with the 2.1.299 controls

Claude Code 2.1.299 (October 14, 2026) added several controls for people who keep long sessions open.

**Stepping away from a large conversation.** The release added idle compaction in the terminal. When a conversation of 200K or more tokens sat idle for about 54 minutes, Claude Code compacted it before its one-hour prompt cache expired, so the next message did not reprocess the whole history. To move the 200K-token minimum, set the `CLAUDE_CODE_IDLE_COMPACT_MIN_TOKENS` environment variable. To switch the feature off, put this in settings.json:

```json
{
  "idleCompaction": false
}
```

The variable and the setting both need v2.1.290 or later.

**Mentioning files by path only.** An `@` mention points Claude at a file from the prompt. The new `CLAUDE_CODE_DISABLE_FILE_MENTIONS` environment variable made Claude receive the paths of mentioned files, which it then reads with its file tools, in place of the files' contents.

**Checking usage and setting defaults.** `/usage` gained warnings for four things: max effort, workflows, always-on context and large tool results. Agent view gained `/effort` and `/fast`, which set what new sessions start with. Typing `/model`, `/effort` or `/fast` there with no argument began opening a picker.

**Coming back later.** The resume command printed at exit started identifying the session by ID and stopped using its name, so that nothing in a session name could run when the line was pasted. For a worktree session, the line switched to `-w` and `-r` when the long flags did not fit the terminal. If neither form fit a kept worktree, rows above the command said where to run it.

Run `claude --version` to see whether your installation includes these changes.